From his kitchen table, the maintainer of a chess-training app limits his Claude Platform organization to his home address. The save goes through, and he assumes that everything was verified. Then the production server gets rejected, his co-developer can't open the Claude Console, and a week later he can't either.

When IP allowlisting (beta) settings are saved, the page checks one thing: the address he is connecting from right now, against the list. That check guards against immediate self-lockout, which is why the current network belongs on the list. It doesn't cover servers, teammates, or whatever address he has tomorrow.

The server and the co-developer's network each need their own public addresses listed. His own lockout fits a known pattern, since home and mobile addresses can often change without notice.